**Someone reading our Claude API latency report asked why a setup vanished after the first round. Where is that supposed to be written down?**

It belongs in the section named "combinations by configurations", one of two sections that the report of a measured latency search adds when many changes are weighed on an eval. A configuration is a combination of model, effort and thinking, while a combination in this heading means a set of other changes switched on together. The section records three things: what the first pass dropped, the number it was dropped on, and what was left out. Naming the eliminated setup is therefore only part of the entry, and the figure behind the decision has to appear with it. The other added section is "the rules written beforehand".